A GLib main loop is mandatory for apps on the Zoom Video SDK for Linux, because the SDK internally dispatches events through Qt/GLib. The Zoom plugin's troubleshooting guide warns that under a `while (running) { sleep(500ms); }` loop, `onSessionJoin` and every other delegate callback never fire. Its pattern:

```cpp
#include <glib.h>

static GMainLoop* loop = nullptr;

gboolean timeout_callback(gpointer data) {
    return TRUE;
}

loop = g_main_loop_new(NULL, FALSE);
g_timeout_add(100, timeout_callback, loop);
g_main_loop_run(loop);

if (loop) g_main_loop_quit(loop);
```